**I maintain an HTTP MCP server. When the connection drops mid-call, Claude Code tells my users to go check whether the tool ran. Can I get it to repeat the call instead?**

Yes, for tools that are safe to call twice. As the builder of the server, you can mark such a tool as safe to repeat, which lets Claude Code repeat a call whose connection was lost before your server answered.

The error your users see, `MCP server "<name>" connection closed before the tool call was answered`, exists because Claude Code can't tell whether the tool ran. Repeating the call could repeat its action, such as creating a second issue. Apply the mark only where a second call does no harm.